A greenhouse control agent on Claude Opus 5 asks for sensor readings through a tool that the application runs. Readings take several seconds, and growers sometimes change the watering policy during that wait. The code appends the new policy to `messages` immediately, and the next Messages API request returns a 400 error.

Claude's call is a `tool_use` block, and the app's answer is a `tool_result` block in the next `user` turn. A mid-conversation system message (`role: "system"`) with content may not be inserted between those two. It may follow the `user` turn that holds the results, so the app queues the policy until the readings arrive:

```text
assistant: tool_use (read sensors)
user:      tool_result (readings)
system:    "Water only after sunset from now on."
```

In that order, the system message follows a `user` turn and ends the array, which is valid on supported models.